**I'm drafting a cutover runbook for EFS customer-owned storage. What traffic is safe at each stage, and when do I escalate?**

For Enterprise Frontier Safeguards (EFS, in beta) with an Amazon S3 bucket, use this order:

1. After the change, send only test requests with no sensitive data until new objects arrive under `slab/` or `safeguards-data/slab/`.
2. Stay on test requests for 10 more minutes. Anthropic's servers don't all pick up the change at once, so Sealed Safety Data might still go to Anthropic-managed storage.
3. After that wait, send the traffic that you need stored in your bucket.

Escalate to your Anthropic account team if no new objects have appeared under either prefix 4 hours after the change. Also ask them before sending real traffic if another workspace already writes to that bucket.